A backend developer finishes a long debugging session in Claude Code and asks Claude to turn it into a shareable runbook with Claude Docs, as a friend at another company does. It isn't offered to him. His organization has zero data retention (ZDR) for Claude Code.

That arrangement is the reason. In organizations with zero data retention for Claude Code, Claude Docs isn't available in Claude Code.

He can still use Claude Docs in chat and in Cowork, where it remains available to such organizations. Before he moves the runbook there, one warning applies: Claude Docs isn't covered by zero data retention. The ZDR that applies to his Claude Code work does not extend to a doc he creates in chat or Cowork.